A field-inspection app on tablets now catches the redirect after an inspector logs in with Claude. The developer holds a one-time code on the device and must decide where to finish the job.

For an on-device flow in Sign in with Claude (beta), the client type settles where Steps 3 to 5 run. These steps exchange the code for an ID token, validate that token, and create or link the account.

A public client, which has no client assertion, does all three in the app.

A confidential client hands them to its back end, because the app doesn't hold the client assertion, a short-lived JWT used to authenticate. The app sends four values: the code, the code verifier, `nonce` and the redirect URI. The back end then returns the product's session in the response body and doesn't set it as a cookie.